A shared Claude artifact lives on a page that Claude hosts. Everyone it is shared with opens that same page and sees the artifact, whether a doc, a deck or another kind, along with its comments. The creator's conversation with Claude is not part of what they see. Until the artifact is shared, other people can't open it.